**Q: I can't code, but I'd love to start a company someday. Am I right that Zapier's AI product lead thinks AI helps people like me?**

Yes, that is his view. Reid Robinson, Lead Product Manager of AI at Zapier, sees AI as a powerful tool for anyone who wants to start a business. In Anthropic's Claude Enterprise case study on Zapier he said, "AI makes it much easier to turn ideas into reality."

Robinson is excited about how AI can help people without technical backgrounds build their own companies and create new things. The case study adds that technical skills were once a barrier, and that AI is opening doors for a new wave of entrepreneurs.